CREparser Deal Review, a plugin that reviews commercial real estate deal documents, is described in its Claude marketplace listing as working "with every figure cited to its source page or cells." The claim accompanies the list of documents that the plugin reviews for screening and due diligence, which are rent rolls, T12 operating statements, offering memoranda, loans and leases.